**Q: What kinds of tools can `anthropic_beta_agent` take?**

The `tools` list on this Anthropic Terraform provider resource holds the tool configurations available to a Managed Agents agent. Each entry can use one of three optional blocks: `agent_toolset_20260401`, `custom` or `mcp_toolset`. The first is the set that contains tools such as `bash`, `read` and `web_search`, and an empty block is a valid way to include it:

```terraform
tools = [{ agent_toolset_20260401 = {} }]
```

An agent is allowed a maximum of 256 tools across all toolsets. If you also list servers in `mcp_servers`, every one of them must be referenced by an `mcp_toolset` entry in `tools`, because unreferenced servers are rejected.